A request that runs longer and bills more tokens because the model keeps reviewing after it has finished is a documented pattern on Claude Sonnet 5.5. It can happen when effort, the parameter for how much the model thinks, calls tools and verifies itself, is set to `xhigh` or `max`. The remedy is a system prompt addition that holds the extra work to the task. Copy it from the guide Prompting Claude Sonnet 5.5, where it appears under "Thoroughness at `xhigh` and `max` effort".